Checksums support integrity verification for enterprise Agent Skills in two steps. Once a Skill has passed review, the organization computes a checksum, a value derived from the Skill's contents. At deployment time, the organization verifies that checksum. A match shows that the files being deployed are the ones that were reviewed, and a mismatch shows that the content changed after review.